`inferenceGatewayBaseUrl` and `otlpEndpoint` are examples of URLs that an admin configures in Claude Desktop on third-party (3P), and such URLs aren't tied to port 443. Either can name another port, and `otlpEndpoint` can also use plain `http://` in place of HTTPS. When a configured URL names another port, the firewall allowlist exported from **Egress** in the in-app configuration window shows that entry in the form `host:port`.